Jobs for a concert-ticketing company's seat-map agent are fetched by a polling program that a developer wrote in-house. She is about to launch it for the first time and wants the connection check to see it.

The program is a worker for a Claude Managed Agents (beta) self-hosted environment on Claude Models on Google Cloud (Anthropic managed), where developers write their own workers. At startup it needs two values: the ID of the environment whose queue it serves, and a worker ID that no other worker is using.

Every time it polls for work, it must put that worker ID, unchanged, in the `Anthropic-Worker-ID` header. The connection check reads `workers_polling` from the environment's queue stats and looks for at least 1, and only workers that send the header are counted. If she leaves the header out, her worker won't appear in that number.